# Comparison: a normal run and a rerun in the single-agent-loop skill

Anthropic's single-agent-loop skill (single-agent-loop-kit repository) runs evals in two situations that handle old code differently. A normal run scores a new change as the next variant. A rerun adds reps, or repetitions, when a comparison was too noisy to act on.

| | Normal run of a change | Rerun after an unclear result |
| --- | --- | --- |
| What runs | The new variant | Both the last kept variant and the new one |
| Naming | Order of changes, starting at `v1` | New paired names, such as `baseline-rerun-v1` and `v1-rerun` |
| Old code | Present in the repo, unused | Executed for the old side, from a second working copy |
| Cleanup | Old files deleted once the person says keep | Second copy removed afterwards |

In a normal run, the aim is to score the system the team would keep. The old path is taken out of every prompt, tool list and list of targets that any model sees, for the main agent and other subagents alike. Leaving the files in place makes a revert a single step. When they are later deleted, nothing a model sees may change; a deletion that would change it counts as its own change and gets its own variant.

For a rerun, the old side must run on the old code. Claude checks out the commit on which the last kept variant was scored, using `git worktree add`, runs the eval there, and directs the output to the same results folder. The commit used by each rerun is recorded.

The new names matter because the skill forbids adding more reps of a task to a variant that has already been compared. One case is handled differently: a task that only has a harness error is filled in inside the variant it belongs to.